**Q: I heard that when Palo Alto Networks set up provisioned throughput for Claude on Google Cloud, it came down to swapping an endpoint. True?**

That matches the account of Gunjan Patel, Director of Engineering at Palo Alto Networks. In the Claude Platform case study on the company, he called the SDK (software development kit) integration for provisioned throughput seamless and summed it up in one sentence: "We just changed the endpoint and it just worked." The case study describes this smooth SDK integration as crucial for deployment. Patel's remark reports his own team's experience with Claude on Google Cloud.